**How to Start Anthropic's Prompt Engineering Interactive Tutorial**

1. **Pick a version.** The tutorial is in the anthropics/courses repository on GitHub, and it also exists on Google Sheets, where it uses Anthropic's Claude for Sheets extension. The tutorial's README recommends the Google Sheets version because it is more user friendly.

2. **Open the first chapter.** Go to `01_Basic Prompt Structure`. The course has 9 chapters plus an appendix of more advanced methods, and it is meant to be taken in chapter order.

3. **Read the lesson.** Each chapter consists of a lesson and a set of exercises.

4. **Experiment at the bottom of the lesson.** Every lesson ends with an area called the "Example Playground". Use it to alter the lesson's examples and see for yourself how a change in the prompt changes Claude's response.

5. **Do the exercises and check them.** Anthropic provides an answer key as a Google spreadsheet, linked from the tutorial's README.

6. **Finish the Beginner level.** Three chapters make up this level. Chapter 1 is Basic Prompt Structure, Chapter 2 is Being Clear and Direct, and Chapter 3 is Assigning Roles. Repeat steps 3 to 5 for each of them before moving on to Chapter 4, where the Intermediate level begins.